**Passing scalars, arrays and structs to a BigQuery query**

Passing an array into a BigQuery query pairs `parameterType.arrayType` for the type with `parameterValue.arrayValues` for the contents. A struct pairs `parameterType.structTypes` with `parameterValue.structValues` in the same way. A simple value needs only `type` and `value`, as in the `INT64` parameter `x` below, whose value `"42"` is written in quotes. The bigquery-api skill in Anthropic's claude-tag-plugins repository shows this form as an entry of `queryParameters`, with `parameterMode` set to `NAMED`.

```json
{"name": "x", "parameterType": {"type": "INT64"}, "parameterValue": {"value": "42"}}
```